**Exported memory from legacy Claude memory: saving and reuse**

Exported memory from the legacy Claude memory experience can be saved as a backup or brought to another AI service. The method is to copy the text and paste it into a local file on the user's computer. One way to produce the text is to ask Claude in a chat, "Write out your memories of me verbatim, exactly as they appear in your memory." An account uses legacy memory if Settings > Capabilities lists Memory or the updated layout shows Generate memory from chat history.